No separate rate applies when a batch request generates a response of up to 300,000 tokens; standard batch pricing covers it. Time is the thing to budget. A single response of that length can run past an hour, so a developer should schedule such work with the batch's 24-hour processing window in mind. Both points concern the Message Batches API beta unlocked by the `output-300k-2026-03-24` header, known as extended output.